`builder.Services.AddSingleton` registers the `HttpClient` of the C# Model Context Protocol (MCP) quickstart weather server. The client's `BaseAddress` points to `https://api.weather.gov`, and a `ProductInfoHeaderValue` from `System.Net.Http.Headers` adds a User-Agent with the name `weather-tool` and the version `1.0`. The server's tool methods, such as `GetAlerts`, declare `HttpClient client` as a parameter.

```csharp
using System.Net.Http.Headers;

builder.Services.AddSingleton(_ =>
{
    var client = new HttpClient() { BaseAddress = new Uri("https://api.weather.gov") };
    client.DefaultRequestHeaders.UserAgent.Add(new ProductInfoHeaderValue("weather-tool", "1.0"));
    return client;
});
```